**Q: I'm new to Claude Code. I keep asking it to do the same side jobs over and over. Is there a way to save those so my teammates get them too?**

Turn them into subagents. A subagent is a scoped helper that runs inside a single Claude Code session with its own context window and tool limits. Each one is defined in a markdown file in `.claude/agents/`, with a name, a description of when to use it, and the tools it may touch. Anthropic's AI-native SDLC playbook (August 21, 2026) advises converting repeated jobs this way and checking the definitions into git so the whole team shares them. The frontmatter of the playbook's example, `.claude/agents/verifier.md`, shows the three parts:

```
---
name: verifier
description: Runs the app and checks the change works before the session
  reports done
tools: Bash, Read
---
```